**Briefing for IT and admins: Claude Code settings by group**

*What changed.* According to Anthropic's changelog entry "Claude Code settings by group", Enterprise Owners no longer have to apply one Claude Code configuration to the whole organization. Each group of members can now have its own server-managed settings. The entry is filed under the department IT and admins and the account type Enterprise.

*Who can use it.* The feature is generally available on Enterprise plans. Organizations with HIPAA enabled are the exception and are not included in that availability.

*A limit to know about.* A group's configuration can include model limits. Those limits apply only in local sessions, so an administrator should not count on a group's model limits taking effect in sessions of any other kind.

*When it takes effect.* The release does not alter existing settings on its own. An organization's Claude Code settings stay as they are until an Owner or Primary Owner switches to group-based configurations. The same roles can switch back later.

| Question | Answer |
|---|---|
| Which plan? | Enterprise |
| Release status? | Generally available |
| Who is excluded? | Organizations with HIPAA enabled |
| What replaces the single organization-wide configuration? | Claude Code server-managed settings for each group |
| Where do a group's model limits apply? | Only in local sessions |
| Who turns it on? | An Owner or Primary Owner |
| Can it be undone? | Yes, they can switch back |